**Q: Claude keeps chiming in on posts in our Slack channel when nobody asked it to. Can I make it speak only when spoken to, and not just for this one conversation?**

Yes. Claude Tag picks up untagged Slack posts when it judges that a reply is warranted, and you can tell it to hold back with a channel-level instruction:

```text
@Claude stay quiet in this channel unless tagged.
```

The wording matters. This message states standing behavior for the channel rather than a request about one exchange, so Claude applies it beyond the current conversation. Teammates who want a response then tag it with `@Claude`.